Watching a containerized agent on ECS calls for logs, alerts and metrics, and one Claude Code Agent demo provides a resource for each. Detailed ECS metrics come from Container Insights. Alerts about CPU and memory utilization come from CloudWatch alarms. Container logs are written to a CloudWatch log group whose retention can be configured. All three are created by the AWS CDK stack kept in the `infrastructure` directory of anthropics/riv2025-long-horizon-coding-agent-demo, a repository that is archived and unmaintained.